**What values should my parser handle for `comments_status` in the Compliance API's Security posture results?**

The field says how to interpret a `null` attestation `comment`. The endpoint returns no comments and sends `not_enabled` or `not_permitted`, but the schema defines five values:

- `not_permitted`: the key has neither `read:compliance_user_data` nor `read:org_audit`, so all `comment` and `attested_by` values are `null`.
- `requires_organization_key`: the key was not created in the organization, as with a parent organization key. Comments are `null`, and retrying is useless.
- `available`: comments were read, so `null` means none exists or it was saved moments ago.
- `not_enabled`: the endpoint returns no comments for this organization.
- `unavailable`: reading failed for this response. A later request might work, though some causes persist until the customer acts.

New values can appear. Treat any unknown one as `unavailable`.